Claude-powered artifacts shift much of the technical work onto Claude, according to Anthropic. In its July 25, 2025 article, the company says Claude takes care of technical details like prompt engineering, error handling, and orchestration logic while an app is being built in the Claude app. Anthropic's stated purpose is to let the creator focus entirely on bringing their idea to life.